When the one server instance holding a Model Context Protocol (MCP) session goes down under the stateful model, the session state goes with it. Recovery falls to the client in three steps: notice that the connection failed, reconnect (likely reaching a new instance through the load balancer), and repeat the whole initialization handshake. This failure path, along with the extra complexity it creates around "resumability", is the fault tolerance argument made in SEP-2575, "Make MCP Stateless", created on 2025-06-18.